The "practical custom UI baseline" in the Zoom plugin's React Native Video SDK event handling example is a single custom session screen, recommended as a production-like test surface. It holds five elements: join and leave actions; local controls for mute-unmute and video on-off; device controls for camera switch and speaker toggle; video tiles for remote participants; and a timestamped event log panel. The partner-built plugin is found in Anthropic's knowledge-work-plugins repository on GitHub.